Tomás, a freelance consultant, has just inherited a client's TikTok advertising account from a previous agency. He does not know whether the numbers can be trusted or whether the campaigns are organised sensibly, and he wants a full review before he touches anything.

The `tiktok-account-audit` skill in the TikTok Ads Skills by PaidSync.ai plugin for Claude audits a TikTok Ads Manager account end to end. It checks tracking first. The audit also covers whether each ad group can leave learning on its optimisation event, meaning the event that the ad group optimises for. Attribution settings, campaign and ad group structure, and budget split are among the other areas it reviews. Tomás can run the audit from the client's TikTok Ads Manager exports or live through the bundled PaidSync connector.